Brand-new sessions in a film-production budgeting tool work after a deploy, but every resumed session returns a 400 error. The tool runs Claude Fable 5.2 with the advisor tool (beta), in which a second model advises the working one, and the deploy changed the advisor's `model`.

That value lives in `tools`. On Claude Fable 5.2 and Claude Mythos 5.2, the prefix check tests whether anything before a thinking block has changed, `tools` included. A resumed session sends earlier thinking blocks back after the edit, so it fails.

There are two ways out:

- Make the advisor change in new conversations only.
- Send the `thinking-binding-controls-2026-08-01` beta header and set `thinking.block_binding.prefix_mismatch_behavior` to `"drop_block"`, which drops the affected blocks and lets the request continue.

The second is a stopgap, because dropping blocks can raise output tokens.